**Q: Our team reaches Claude through Amazon Bedrock, and a sister team uses Google Vertex AI. Now that the Files API is out of beta, can we both upload a document once and refer to it by ID?**

Neither team can. The Files API, which stores an upload so that Messages API requests can reference it by `file_id`, is not available on Amazon Bedrock or on Google Vertex AI. It is true that the feature has left beta and no longer needs a beta header, but those two platforms still don't offer it.

When planning for Bedrock or Vertex AI, leave out any design that depends on Files API uploads, such as TypeScript calls to `client.files.upload` or document blocks with `source: { type: "file", file_id }`.